**Q: A teammate told me not to assume that a Zoom Meeting SDK feature behaves the same in Electron on every platform and release. Is that a real concern?**

Your teammate is right, according to the `zoom-meeting-sdk-electron` skill in the partner-built Zoom plugin, found in Anthropic's knowledge-work-plugins repository. Its warning reads: "Feature support differs by platform/version; check module docs before implementation."

Both the platform and the version can change what is supported, and the skill places the check ahead of the coding work. Among its references, the skill links a Module Map at `references/module-map.md` and an Electron API reference index at `references/electron-reference.md`. Its troubleshooting documents also include one on version drift, `troubleshooting/version-drift.md`.